The onboarding wizard for a bicycle-share operator is nearly finished, except for one step. When a new city launches, the developer wants it to define a tailored set of Claude permissions and hook that set to the city's team. She cannot find a write call for it.

No such call exists. In a Claude Enterprise (claude.ai) organization, a tailored permission set is a custom role, and the Admin API treats custom roles as read-only. It can show the roles and which roles are attached to each group, but it cannot change either one.

The step therefore belongs to a person. The wizard can link to claude.ai organization settings at https://claude.ai/admin-settings, where custom roles and their group attachments are managed. Afterwards it can check the result with `GET /v1/organizations/rbac_roles` for the roles and `GET /v1/organizations/rbac_groups/{rbac_group_id}` for the roles attached to the group.